**Must I pick between my old memory store and the one a Claude Managed Agents dream built, or can a session have both? And where's the new store's ID?**

Either arrangement works: the output store can replace the input store or be attached alongside it. A dream (research preview) writes its reorganized memories into a new store. After the dream is `completed`, find the `dream.outputs` entry whose `type` is `"memory_store"`, read its `memory_store_id`, and list it under `resources` when you create a session. In Python:

```python
output_store_id = next(
    output.memory_store_id for output in dream.outputs if output.type == "memory_store"
)

session = client.beta.sessions.create(
    agent=agent_id,
    environment_id=environment_id,
    resources=[
        {"type": "memory_store", "memory_store_id": output_store_id},
    ],
)
```

This session uses the output store by itself. To keep the input store too, include it as another `memory_store` resource.